A developer at a freight-rail operator has an audit script that reviews Claude activity overnight. By morning the question has been answered, the tool has run and the upload has been saved. She wants a say beforehand.

Inference hooks give a Claude Enterprise organization that timing. Anthropic asks the organization's AI security server, an HTTPS service that returns allow or deny, ahead of the guarded action. There are three events:

- `prompt` fires before inference starts, one time for each governed inference request.
- `tool_call` fires when Claude's response contains tool calls, before any of them runs, provided **Validate tool calls** is on.
- `file` fires before a file is stored, provided **Check files** is on and a file check covers that file. File checks are in beta and cover only some claude.ai uploads.

Both `prompt` and `tool_call` also need **Check prompts and tool calls**, which is on by default.